**Q: Which `anthropic-` headers can I set when creating a Message Batch? Are any of them mandatory?**

The Create a Message Batch endpoint, `POST /v1/messages/batches`, accepts three such headers. Each takes a string, and all three are optional:

- `anthropic-version`
- `anthropic-user-profile-id`
- `anthropic-workspace-id`

The `anthropic-user-profile-id` header needs the most care. It gives the user profile ID to which the requests in the batch are attributed, and it is meant for acting on behalf of a party other than your organization. It covers every request in the batch, and an individual request whose `user_profile_id` body field conflicts with the header is errored.